The Terminal49 plugin for Claude, which tracks ocean shipments and containers, has seven container-related tools among the 13 on its Claude marketplace listing:

```
get_container
get_container_route
get_container_transport_events
list_containers
search_container
track_container
summarize_containers
```

Three of them start with `get_container`. Two use the plural form in their names, `list_containers` and `summarize_containers`, while the other five use the singular.